# Briefing: required infrastructure in a differentiated math lesson

**Subject:** Rule R5 in the math reference of Anthropic's `k12-lesson-differentiation` skill, which directs Claude to produce one teacher plan and three student worksheets (Below, At and Above tiers).

**Requirement:** Every differentiated lesson includes four elements.

1. *Formative check.* This is a tiered exit ticket or a mid-lesson prompt; "monitor students" does not qualify. It appears in the teacher plan and on each level's worksheet.
2. *Anchor activity.* Early finishers get a standard-aligned task rather than busywork. The text is written to students in `shared.anchor_activity` and printed on all three worksheets as well as covered in the teacher plan. If it exists only as a description in the plan, the lesson has failed this requirement.
3. *Flexible-grouping language.* The teacher plan bases tier assignments on evidence from the lesson at hand and states explicitly that they can be revised after the formative check. Tiers are not static ability tracks.
4. *Per-level misconception notes.* Each note in the teacher plan gives the error pattern, a teacher prompt and a small-group signal. The notes come from the Learning Commons Knowledge Graph when it is available.

**Additional requirement:** Each worksheet finishes with a single open-ended reflective prompt, and no tier is exempt. "Explain your thinking" and "What strategy did you use and why?" are the examples given. Claude stores the prompt as `shared.reflect_prompt` and names it in the Worksheet tasks line for every tier in the teacher plan. A task that is printed for students but never mentioned in the plan counts as a failure.